The `bash`, `edit` and `glob` entries under `tools.agent_toolset_20260401.configs` share one shape in the `anthropic_beta_agent` data source of the Anthropic Terraform provider, which reads a Managed Agents agent. Each exposes two read-only attributes: `enabled`, a Boolean, and `permission_policy`, typed as Attributes, which is the permission policy for tool execution.